When client-facing content includes projections, a template sentence tells readers three things: such statements "are hypothetical in nature, do not reflect actual results, and are not guarantees of future results." Its subject is "Projections and forward-looking statements," and a firm is expected to adjust it to its approved language. The sentence is the forward-looking template in the SEC compliance checklist, a July 2026 reference file for the compliance skill of Anthropic's Claude for Financial Advisors plugin.